"Does this option go with the picture data or beside it?" The question comes from a junior developer on a floor-plan tool that asks Claude where the doors are. She wants oversized plans refused rather than shrunk, and her draft tucks the option in among the media type and the encoded bytes.

In a Claude Messages request, the option is the `transformations` field, and it belongs at the top level of the image content block. It is a sibling of `type` and `source`, and it does not go inside `source`:

```json
{
  "type": "image",
  "source": { "type": "base64", "media_type": "image/png", "data": "..." },
  "transformations": { "oversized_image": "error" }
}
```

Here `source` holds `type`, `media_type` and `data`, while `transformations` holds `oversized_image`. The value `"error"` makes the API reject a request whose marked plan would be resized. Omitting the field gives the default, `"downsize"`, which resizes automatically.